A developer of a note-taking app streams Claude's output in Ruby and wants two behaviours: print words as they arrive, and run extra code each time a whole part of the reply is finished. Looping over text alone gives her no signal for the second case.

The Anthropic Ruby SDK lets her handle individual events. She iterates the `MessageStream` returned by `client.messages.stream` with `stream.each do |event|` and matches on classes in the `Anthropic::Streaming` namespace.

```ruby
stream.each do |event|
  case event
  when Anthropic::Streaming::TextEvent
    print(event.text)
  when Anthropic::Streaming::ContentBlockStopEvent
    print("\n\ncontent block finished accumulating #{event.content_block}")
  end
end
```

`TextEvent` carries new text in `event.text`, and `ContentBlockStopEvent` carries a finished content block in `event.content_block`. The event types that the SDK's helpers document are only the ones that the SDK extends. They are not the full list of events that the API returns.